Priya is chasing a flaky integration test in Claude Code, and the next step is to comb through thousands of lines of old build logs. Last time she did that, her conversation filled with log text she never looked at again.

This side task suits a subagent. In Claude Code, subagents are specialized AI assistants that handle specific types of tasks. The signal to use one is a side task that would flood the main conversation with search results, logs, or file contents you won't reference again. The subagent reads the logs in its own context and returns only the summary, so Priya's main conversation receives the findings without the raw output. The subagent sends its own requests, and they count toward the same usage limits as her main conversation.